**Q: What's the point of structured outputs in the Claude API if I can just write "reply in JSON" in my prompt?**

The feature addresses output that is invalid or that your code can't parse. With structured outputs you give the Messages API a JSON schema, Claude's response is held to it, and a response that finishes normally is valid and parseable. You don't register an extra tool for this. It extends the API's response format, its tool parameter validation, or both.

The condition "finishes normally" matters, so check `stop_reason` before parsing. With `"refusal"` the output may not match the schema, and with `"max_tokens"` it may be incomplete. On Claude Opus 5.6 and Claude Sonnet 5.6, discard any response that ends with `"schema_enforcement_failed"`.